An IT administrator at a furniture manufacturer keeps a list of every outside address that the company's tools connect to. The operations director has asked to add the FDE App plugin from the Claude marketplace, and the administrator needs to know whether it links to an outside service and, if so, which one.

It does. FDE App, which its listing presents as a Forward Deployed Engineer for use in Claude or Codex, includes a connector, meaning the part of the plugin that connects to a service. Under "What's included," the listing names this connector "Fde App" and says that it connects to fde.digitaloperationsinstitute.com. The administrator can record that exact address next to the connector's name, and can check both on the plugin's page at claude.com/marketplace/plugins/ai-operations-consultant.